**Moving a half-written building spec to a fresh thread**

An architecture firm's specification writer tried to continue a paused turn on a Claude API message thread and got an `error_code` beginning with `thread_`. The developer wants to retry in a new thread, reusing the slim request and tweaking a few settings along the way.

Under Resumable Messages (beta, header `resumption-2026-10-08`), which continues paused turns from a token, the slim form suits only a continue request, where `system` and `tools` are omitted. Resuming with the full conversation, whether in a new thread or without `thread`, needs all of these:

- `system` and `tools`
- the earlier turns
- the complete blocks
- the same token
- the same beta headers

The tweaks need care too: the limit on fields that can change applies in a new thread as well.